The access token stored by CLI sign-in (`ant auth login`) travels to the Claude API in one of two ways. SDKs and the `ant` CLI locate it unaided: a client created with no arguments uses it, and in Java you use `fromEnv()`. cURL needs this option on each request:

```bash
-H "Authorization: Bearer $(ant auth print-credentials --access-token)"
```

If `ANTHROPIC_API_KEY` is set, the SDK and the CLI use that variable and don't look for the sign-in.